**`processVideo` in the Zoom plugin's RTMS example**

`processVideo` is the video handler in the example code for Zoom RTMS (Realtime Media Streams) from the Zoom plugin in Anthropic's knowledge-work-plugins repository. Frames arrive H.264-encoded as base64 data. The function decodes each frame, a step that requires ffmpeg or similar, and passes the result to AI processing along with the message's `width`, `height` and `timestamp`.

```javascript
function processVideo(message) {
  // Video format: H.264 encoded
  const videoFrame = Buffer.from(message.data, 'base64');
  
  // Decode H.264 frame (requires ffmpeg or similar)
  const decodedFrame = h264Decoder.decode(videoFrame);
  
  // Process for AI (face detection, emotion analysis, etc.)
  aiProcessor.analyzeFrame(decodedFrame, {
    width: message.width,
    height: message.height,
    timestamp: message.timestamp
  });
}
```